A birdwatching app tags sighting notes with Claude Haiku 5.5 through single calls, and a weekly agent compiles regional digests on the same model. The developer wants to choose the processing location for both and needs to know where each part can run.

Claude Haiku 5.5 (`claude-haiku-5-5`) supports data residency, which sets where inference runs via `inference_geo`. Through the Messages API, the tagging calls can use it on the Claude API, Claude Platform on AWS or Claude Models on Google Cloud (Anthropic managed). Through Claude Managed Agents, the digest agent can use it on the Claude API or Claude Platform on AWS.

Choosing `"us"` costs 1.1x the standard rate. On Claude Haiku 5.5 that multiplier also applies to the higher prices for prompts over 100,000 tokens, which matters if a digest prompt grows long.